Someone who wants feedback on their own store screenshots, whether the whole set, one image or just a caption, is the intended user of a skill in the AppScreens plugin for Claude. The skill is `screenshot-audit`. After reviewing screenshots for the App Store or Google Play, it names the one that should be fixed first and explains both the reason and the method.